Someone who wants an AI caller to phone a US business, whether to book an appointment, make a restaurant reservation, get a table or ask a question, can find a plugin for that job in the Claude marketplace on claude.com. Every call needs the user's confirmation, and afterward the user gets back what the business said. The plugin is named PlaceCall.